**Most of my agent's tools get used on maybe one turn in ten, yet I send every schema each time. Can Claude load them only when needed, and won't that wreck my prompt cache?**

The Claude API's tool search tool does this, and the cache survives. You add the tool search tool to your request and mark the occasional tools with `defer_loading: True`. Deferred tools stay out of the prefix, so the only definitions rendered upfront are the tool search tool itself and whatever you left un-deferred. When Claude needs a deferred tool, it loads that tool by name while preserving your prompt cache.

Savings are modest with about a dozen tools and grow with schema size. A smaller prefix doesn't guarantee a cheaper task, so confirm the effect on your own eval.